Prompt visibility and failure impact both follow from one decision that you make when serving Claude to customers. A customer may or may not be able to see parts of your prompts, and a key failure or a bucket failure reaches different parties, depending on whether you or the customer holds the key and the safety data bucket. The decision is part of Enterprise Frontier Safeguards (EFS) for customer traffic (beta), and Anthropic recommends that you be the holder unless a customer needs their own.